`account:master` is a Zoom classic OAuth scope described as "View and manage sub accounts". According to the Zoom plugin's classic scopes reference in Anthropic's knowledge-work-plugins repository, it has 12 associated APIs. Four deal with sub accounts directly: create, list, get details and disassociate. The others update the account owner, update options, get plan usage, list upcoming renewal accounts, get the account's managed domains, get its trusted domains, and upload or delete virtual background files.